A front-end engineer working through Anthropic's Research Desk workshop (anthropics/cwc-workshops) has finished sending messages to the desk and now needs the replies to stream back to the web console. He is looking for the completed code for that half of the chat round-trip.

That piece is TODO 2 among the workshop's numbered `TODO(workshop-N)` stubs. Its finished version is in the `research-desk/solutions` folder at `src/app/api/desk/stream/route.ts`, which is the SSE event-stream proxy. Of the five solution files, it is the only one outside `src/lib`, so searching that directory will not turn it up.

Because solution files keep the paths they have in the app, he can open his own `src/app/api/desk/stream/route.ts` beside the finished one and compare them, or copy the finished one over his. The copy in the solutions folder is excluded from the app's build.